`CLAUDE_CODE_SYNC_PLUGIN_INSTALL` is an environment variable that belongs in Claude Code managed settings that install a plugin with hooks for Claude Desktop on 3P. Set it to `"1"` under `env`:

```json
"env": {
  "CLAUDE_CODE_SYNC_PLUGIN_INSTALL": "1"
}
```

With the variable set, each new task and each new Chat conversation clones the plugin's marketplace before its first reply, so the marketplace repository should stay small. Without it, a session can start without the plugin's hooks, the actions that run at set points in a session.